**`error.details.error_code` in Delete Skill responses**

`error.details.error_code` is the field in the response body that holds the listed error code when the Claude API's beta Delete Skill endpoint (`DELETE /v1/skills/{skill_id}`) returns one. The path means the `error_code` key inside `details`, inside `error`. Its listed values for this endpoint are `claude_code_key_creator_not_member` and `organization_on_hold`, each returned with HTTP status 400.